Upgrading an application to Claude 4.7 or any newer model breaks Messages API requests that still carry a fixed thinking budget. Those models answer such a request with HTTP status 400 because they do not support it. The setting at fault is a `thinking` object whose type is `"enabled"` and which includes `budget_tokens`. That combination is called extended thinking, and Claude Platform treats it as a deprecated legacy feature. The replacement that Anthropic recommends is adaptive thinking.